**Q: What's in Claude for Financial Services for PE deal teams and the back office?**

Three vertical plugins in the anthropics/financial-services repository cover that ground.

The private-equity plugin adds sourcing, screening, diligence checklists, IC (investment committee) memos and portfolio monitoring.

The fund-admin plugin adds GL (general ledger) recon, break tracing, accruals, roll-forwards, variance commentary and NAV (net asset value) tie-out.

The operations plugin adds KYC (know your customer) document parsing and rules-grid evaluation.

Each is added on top of financial-analysis, the core plugin with the shared modeling skills and data connectors. The repository's agents do not post to a ledger or approve onboarding, and every output is staged for human sign-off.